**Q: `hubspot` and `small-business:hubspot` both authorized. Which one does a skill call?**

It calls the owner's own account-level entry. In Anthropic's small-business plugin, the connector-neutrality file holds that "Identity is the product, not the registration," so `small-business:<name>` and `<name>` are one connector. Skills call whichever entry is authorized and never both. With both authorized, the account-level entry is used because it already has consent and survives a plugin uninstall. Two registrations of one vendor also never trigger the source-of-record question, which asks the owner which connector supplies totals. That question is for two different vendors in a category, such as two ledgers or two CRMs.